**Did Claude Code's compaction get faster at some point? I also thought finished agents only stayed ready for an hour.**

Both changed in Claude Code 2.1.341. Compaction speed improved because `/compact`, auto-compact and `/rewind` began writing the summary directly, skipping the draft they previously produced first.

The one-hour figure describes the earlier behavior. Since 2.1.341, agents that have finished usually stay ready for up to 4 hours instead of one. That longer window holds while the agents view is open, and the changelog says "usually", so it isn't guaranteed for every agent.